# Decision Guide: Matching Claude Code's Settings to Your Proxy

The right Claude Code configuration depends on what kind of proxy your network runs. Find your case below.

**The proxy needs no credentials.** Set `HTTPS_PROXY`, the recommended variable, as in `export HTTPS_PROXY=https://proxy.example.com:8080`. If HTTPS is not available, use `export HTTP_PROXY=http://proxy.example.com:8080`.

**The proxy is a SOCKS proxy.** Claude Code has no support for SOCKS proxies.

**The proxy asks for basic authentication.** Put the username and password in the proxy URL:

```bash
export HTTPS_PROXY=http://username:password@proxy.example.com:8080
```

Keep the real password out of scripts. Supply it from an environment variable or from secure credential storage.

**The proxy asks for NTLM, Kerberos or another advanced scheme.** Consider an LLM gateway service that supports your authentication method.

**gRPC telemetry must pass through the proxy too.** This works with a proxy that accepts `http://` connections. On macOS and Linux, Claude Code's gRPC exporter ignores the uppercase variables, so add two lowercase ones. Give `https_proxy` the proxy's `http://` URL. Give `no_proxy` every host from your `NO_PROXY` list, comma-separated, without spaces, ports or `*`. Claude Code's other requests then use the `https_proxy` URL as well.

**Several proxy variables are already set on the machine.** Claude Code accepts both lowercase and uppercase names and takes the first one that has been set, checking in this sequence:

1. `https_proxy`
2. `HTTPS_PROXY`
3. `http_proxy`
4. `HTTP_PROXY`

A lowercase `https_proxy` therefore wins over an uppercase `HTTPS_PROXY` when both are present.